**Runbook: intake rules for a field-inspection app on the Claude API**

Inspectors submit notes, photos, PDFs and sensor exports of any size. These rules apply before a submission is placed in a request.

**Rule 1: count first.** User-supplied input has no natural bound, so the token-counting endpoint serves as the ingestion gate. A payload that counts as oversize takes one of three paths: truncation, summarization, or routing to the Files API.

**Rule 2: downscale photos and PDFs.** Vision inputs are tokenized by pixel area, at roughly one token per 28×28 patch. Cost follows resolution and ignores how much information the picture holds, so a photo of a blank wall costs as much as a dense diagram of equal dimensions. A rough estimate in Python:

```python
def approx_image_tokens(width, height):
    return width * height / (28 * 28)

approx_image_tokens(1280, 720)  # about 1,176
```

Resize to what the task needs. A safe default is 1280×720, which caps an image near 1,200 tokens. That figure rests on the current formula, so confirm it in the Vision docs.

**Rule 3: mount large sensor exports.** When the inspector's question is computational, such as the peak reading per floor, don't inline the table. Mount it with the Files API and let the model work it out through code execution, so that the sandbox handles the rows and only the answer enters context.

**Exception to rule 3.** A file with nothing to extract or compute gains nothing from the sandbox, and the round-trip merely adds tokens. Account for container time as well, because it bills hourly beyond a free allowance.